Running `claude -p` against a freshly cloned project, a QA tester named Ingrid notices that requests to the team's MCP server lack the generated login token. Her terminal also shows a message containing `headersHelper not run`.

A `headersHelper` is a shell command that Claude Code runs to generate headers when connecting to an MCP server. For a server in a project `.mcp.json` or at local scope, it runs only once the project folder is trusted. Until then, Claude Code still connects the server, but with its static `headers` alone, the fixed values written in the configuration. Anything the helper would have added is absent.

In a `claude -p` or SDK session, Claude Code also prints one `headersHelper not run` line per server to stderr, and the line tells how to grant the trust. Ingrid should trust the project directory itself, since a parent folder's trust doesn't count.